After his company moved Claude Desktop from a cloud provider to Claude Enterprise, Kenji, a backend developer, sees his coding sessions for the main repository but none from a side project in another folder on the same laptop.

The difference is folder trust. During the migration, Code sessions in folders that Claude Code on the computer trusts come over automatically. Code sessions in untrusted folders on that computer wait for the user. To recover the side project's sessions, Kenji trusts the folder and then adds the sessions in **Settings > Privacy > Import**.

Nothing was lost in the meantime, since the migration never changes or deletes the data of the cloud-provider app, called Claude (third-party). Sessions on SSH hosts follow separate rules based on a matching folder in the user's home folder.